**Doesn't the Python `EnvironmentWorker` catch SIGTERM by itself? I figured memory edits would be saved whenever my per-session container is told to stop.**

It doesn't. `EnvironmentWorker`, the SDK worker for self-hosted Claude Managed Agents sandboxes, installs no signal handlers. Your entrypoint has to convert the signal into task cancellation, because a cancelled worker still uploads changed memory-store files, while a killed one runs no teardown.

Run `handle_item()` as a task, register `task.cancel` for both signals, and swallow the resulting `CancelledError`:

```python
import asyncio, contextlib, signal
from anthropic import AsyncAnthropic
from anthropic.lib.environments import EnvironmentWorker

async def main() -> None:
    async with AsyncAnthropic() as client:
        task = asyncio.create_task(EnvironmentWorker(client, workdir="/workspace").handle_item())
        loop = asyncio.get_running_loop()
        for signum in (signal.SIGINT, signal.SIGTERM):
            loop.add_signal_handler(signum, task.cancel)
        with contextlib.suppress(asyncio.CancelledError):
            await task

asyncio.run(main())
```

Allow at least 30 s after SIGTERM before any hard kill.